**Q: I want Claude to call my own functions, and maybe search the web or edit text too. How much of that does the Vertex AI course on Claude Academy get into?**

All three appear in the "Tool use with Claude" module of "Claude with Google Cloud's Vertex AI". After an introduction and a project overview, the lessons cover tool functions, tool schemas, handling message blocks and sending tool results. Next come multi-turn conversations with tools, implementing multiple turns and using multiple tools. The final four lessons are "The batch tool", "Tools for structured data", "The text edit tool" and "The web search tool". A quiz on tool use with Claude ends the module.